`client.Beta.Organization.Analytics.CostReport.List` gives Go programs access to an organization's cost report through the beta part of the Anthropic Go SDK (anthropic-sdk-go). Called with a context and an `anthropic.BetaOrganizationAnalyticsCostReportListParams` query, it performs GET /v1/organizations/analytics/cost_report and returns `*pagination.ReportPageCursor[anthropic.BetaAnalyticsCostReportTimeBucket]` and an error value.

```go
client.Beta.Organization.Analytics.CostReport.List(ctx context.Context, query anthropic.BetaOrganizationAnalyticsCostReportListParams) (*pagination.ReportPageCursor[anthropic.BetaAnalyticsCostReportTimeBucket], error)
```